**Runbook: overnight contract-drafting job on the Claude API keeps timing out**

*Scope.* This job asks Claude Opus 5.5 for very long drafts with thinking, meaning Claude reasons in `thinking` blocks before writing.

*Step 1: estimate the thinking volume.* Slower responses are normal when Claude thinks. If a request involves more than about 32,000 tokens of thinking, timeouts and connection limits become a risk, and the request belongs in batch processing.

*Step 2: check whether the draft needs more than 128K tokens.* The extended output beta raises the ceiling, in batches only.

| 300K in batches with the beta | Beta not available |
| --- | --- |
| Opus 5.5, 5, 4.8, 4.7, 4.6 | Opus 5.6, Opus 4.5 |
| Sonnet 5.5, 5, 4.6 | Sonnet 5.6 |
| Haiku 5.5 | Haiku 4.5, Mythos Preview |

Claude Opus 5.5 qualifies. Upgrading this job to Claude Opus 5.6 would give up the 300K ceiling and leave 128K.

*Step 3: handle unfinished thinking correctly.* When Resumable Messages is turned on and a `thinking` block is incomplete, `content` omits that block. It has no signature, and it can't be sent back in a later request. Keep the token, because nothing else continues the block. Don't treat the missing block as a parsing bug.

*Step 4: reduce the work if the job must stay interactive.* Lower `output_config.effort`. Effort governs the whole response, thinking included, so a lower level cuts latency and cost. Setting `thinking` to `"disabled"` is not an option on Claude Opus 5.5, which answers that value with a 400 error.